Computer access and Claude in Chrome are separate features with different outcomes under customer-managed encryption keys (CMEK) on Claude Enterprise. Computer access can't be turned on, so Claude can't use a member's computer in chats on the web or in the mobile apps. That setting doesn't govern chats in Claude Desktop on that computer. Claude in Chrome lets Claude use a member's browser and is encrypted with the customer's key. Its setting is under **Organization settings** in claude.ai, at claude.ai/admin-settings/browser-extension.